**I keep mixing up `ant beta:worker poll` and `ant beta:worker run`. I assumed both go inside the container. Is that wrong?**

Only one of them does. In the spawn-script setup for self-hosted sandboxes in Claude Managed Agents (beta), the two `ant` CLI commands live on opposite sides.

On the host, the poller claims work and calls your script for each work item:

```bash
ant beta:worker poll --on-work ./spawn.sh
```

Inside the sandbox, the worker is the image's entrypoint:

```dockerfile
ENTRYPOINT ["ant", "beta:worker", "run"]
```

When the sandbox starts, `ant beta:worker run` reads the session details from environment variables, handles that one session, and then exits. Claiming work is the host poller's job, and your spawn script is the bridge that launches the sandbox and passes those variables in.